**`ant beta:sessions:resources add` without `--type`: how does it know what I'm adding?**

*A teammate dropped the flag from a command and I expected an error.*

Version 2 of the `ant` CLI, which uses Claude API version `2026-10-21`, treats `--type` as optional on that beta command. `file` is the only value the flag can take there, so the CLI sends it on your behalf. Your teammate's command is valid in v2.

There's no need to edit the rest of your scripts to match. A command that still includes `--type file` continues to work, which means this change requires nothing from you.